Mireille maintains an open-source scheduling library and has tried automated reviewers before. Each one buried her in comments that turned out to be wrong, so she stopped reading them. She wants a machine check on incoming pull requests that reports fewer things and gets more of them right.

The Code Review Plugin, found at `plugins/code-review` in Anthropic's `claude-plugins-official` repository on GitHub, is designed around that problem. It automates pull request review by launching several specialized agents in parallel, and each one audits the changes independently from a different perspective. The plugin then applies confidence-based scoring, meaning each finding is rated by how likely it is to be real. False positives, which are reported problems that are not actually problems, get filtered out. The stated aim is that only high-quality, actionable feedback is posted.